**Does `managed_settings_invalid` just mean unreadable settings?**

*I got this from the TypeScript Agent SDK and figured our policy settings couldn't be read, but they seem fine.*

Unreadable settings are only one of three causes. As a value of `startup_failure_reason`, the result field (Agent SDK v0.3.274 or later) that says why Claude Code refused to start, `managed_settings_invalid` means one of these:

- Managed policy settings couldn't be read.
- The organization pin names no organization.
- Managed model restrictions leave no permitted model for the Default option.

If the settings are readable, look at the pin and the model restrictions. The result's `errors` array carries the failure message.

A related but separate value is `remote_settings_required_unavailable`, which means that managed settings the organization requires couldn't be loaded.